Angle-cut is a transition style in the QuickDesign skill's UGC video pipeline for podcast, editorial, cinematic or multi-shot storytelling, or for users who ask for "different angles". The agent generates angle-shifted reference images for segments 2..N with nano-banana-2, at about 24 credits per edit at 2K (the default) or about 48 credits at 4K when product detail matters. The skill says angle-cut is also likely better when the reference image carries scene-narrative weight, such as an editorial pose, prop interaction or dramatic lighting. The choice is then surfaced in the plan summary so the user can switch.